`evaluatedPermission` is a property on `agent.tool_use` and `agent.mcp_tool_use` events in the PHP SDK for Claude Managed Agents (beta namespace). The value `'ask'` marks a tool call that is paused until the client decides on it. Two permission policies lead there: `always_ask`, and `auto` when it reaches no determination about the call.

```php
if (in_array($event->type, ['agent.tool_use', 'agent.mcp_tool_use'], true) && $event->evaluatedPermission === 'ask') {
    // paused for your decision
}
```